**Got `transcript_read_server_busy` from the Compliance API. Retry how?**

This 429 comes from `GET /v1/compliance/apps/sessions/local/{session_id}/messages` on a page of a very large session. Wait the number of seconds given in `retry-after`, then send the identical request. Keep the `page` value you used, and if the request had no `page`, leave it out again. Should the error return, wait and resend the same way.

With no `retry-after` header, use exponential backoff: begin at 1 second and double up to 60 seconds. If the error keeps showing up across separate runs, contact your Anthropic representative and include the `request-id` response header.